Tomasz freelances and clones a new client repository almost every week. He switched off the server-side check for Claude Code's auto mode outside any project, and he got into the habit of reading each repository's settings files and plugins in case one of them turned it back on.

For that particular worry, updating Claude Code is the answer. Version 2.1.319 (November 6, 2026) changed auto mode so that neither a project's settings files nor a plugin can switch the server-side check back on once the user has switched it off outside the project.

The condition is where the choice was made: it has to be outside the project, as Tomasz's was. To confirm that his installation has the change, he checks for 2.1.319 or later:

```bash
claude --version
```